Authentication is settled at build time for the Anthropic C# clients that reach Claude through a cloud platform: Bedrock, Bedrock Mantle, Foundry, Google Cloud, AWS and `AnthropicVertexClient`. Most of them put it in the `Authorization` header. In their releases based on `Anthropic` v13 (API version `2026-10-21`), an `ApiKey` or `AuthToken` supplied later through `WithOptions` has no effect. If an `AnthropicAwsClient` needs another key, construct a second client and supply `ApiKey` in `AwsClientOptions`.